`meeting_summary:master` is a classic Zoom OAuth scope described as "View and manage sub account's user meeting summaries". It has three associated APIs: Get a meeting or webinar summary, List an account's meeting or webinar summaries, and Delete a meeting or webinar summary. The Zoom plugin for Claude lists three `meeting_summary` scopes in its classic scopes reference, the other two being `meeting_summary:read` and `meeting_summary:read:admin`, and the master scope is the only one of them that includes deletion.